Soft freeze is a milestone in the Model Context Protocol (MCP) release cycle set by SEP-3398, accepted on 2026-10-14. It falls 2.5 months before a specification release. At soft freeze, Core Maintainer review closes and the scope of the release is frozen to SEPs (MCP proposals) that are Final and merged. A proposal bound for that release must therefore reach Final status and be merged by this point.